**Case and trailing dots in Claude Code's HTTP hook allowlist**

*One of our hook URLs uses `hooks.example.com.` with a dot on the end, and another has capitals in the hostname. Do I need extra patterns in `allowedHttpHookUrls` for those?*

You don't. `allowedHttpHookUrls` is the Claude Code setting that limits the URLs HTTP hooks can target, and its hostname matching is case-insensitive. It also treats `hooks.example.com.` the same as `hooks.example.com`. The trailing dot marks a fully qualified domain name, and DNS regards the two spellings as one host. A single pattern handles those variants:

```json
{
  "allowedHttpHookUrls": ["https://hooks.example.com/*"]
}
```

With that list, hooks aimed at `https://hooks.example.com./` or `https://HOOKS.example.com/` match just as the lowercase, dotless hostname does.